Someone who wants to know what Anthropic does with prompts and completions retained from a Covered Model such as Claude Fable 5.1 should start from the type of plan involved. Covered Models are Claude models designated for additional safeguards. Commercial customers and consumers each have their own collection of articles describing how inputs, outputs, and other information are used. Both collections are part of Anthropic's Privacy Center at privacy.claude.com.